**`budget` is a creation-time decision**

`budget` (`Budget` in C# and Go) caps the list cost of a Claude Managed Agents (beta) session, and it has to be set when the session is created. A later session update accepts a non-null `budget` only if the session has one at that moment. Two consequences follow. A session that started without a budget never gains one, and a session whose budget was removed with `"budget": null` can't have it restored. Only a budget that still exists can be replaced with a new cap.